**Form filling in my PDF Agent Skill branches depending on the document. Where does a workflow like that go, and how might it start?**

Give it a file of its own. Anthropic's PDF Skill example places the workflow in `pdf/forms.md`, and `SKILL.md` only points to it. The first step determines whether the PDF has fillable form fields, using a script run from the directory that contains `forms.md`:

```bash
python scripts/check_fillable_fields <file.pdf>
```

Depending on the result, Claude continues with either the "Fillable fields" or the "Non-fillable fields" instructions. The fillable branch begins with another script, run from the same directory:

```bash
python scripts/extract_form_field_info.py <input.pdf> <fields.json>
```

Because the file is bundled content, Claude loads these steps only when a form needs filling.